**What does the body of a Managed Agents webhook look like? I want to sketch my types before registering an endpoint.**

When a Claude Managed Agents resource changes state, Anthropic POSTs a JSON envelope to your HTTPS endpoint. It has four top-level fields: `type`, which holds the value `"event"`, then `id`, `created_at`, and a nested `data` object. A delivery announcing that a session went idle looks like this:

```json
{
  "type": "event",
  "id": "whe_9d5c1f7e...",
  "created_at": "2026-03-18T14:05:22Z",
  "data": {
    "type": "session.status_idled",
    "id": "session_01XYZ...",
    "session_id": "session_01XYZ...",
    "organization_id": "8a3d2f1e-...",
    "workspace_id": "c7b0e4d9-..."
  }
}
```

The three outer strings describe the event itself, while `data` says which kind of change happened and which resource it touched. Payloads are thin by design: you get the event type and resource IDs, and you fetch the resource for its current state.